**Q: Which Claude model does the embeddings tool search notebook run on, and where is it set?**

It uses `claude-sonnet-5-5`. The Claude Cookbook recipe "Tool search with embeddings" defines the model in a Python constant during setup, just before the Anthropic client is created:

```python
# Define model constant for easy updates
MODEL = "claude-sonnet-5-5"
```

The stated reason for the constant is easy updates, so that line is the one to edit when changing the model. Note that `MODEL` names the Claude model only. The embedding model that powers the semantic search is separate: the recipe loads `sentence-transformers/all-MiniLM-L6-v2` into a variable called `embedding_model`.